An agent in Claude Managed Agents can query Linear while the Linear key remains on your host. The agent supplies a query and variables as tool input, and your stream-reading process passes them to its own authenticated client, only for calls evaluated as `allow`. This arrangement also suits local eval scripts, the `gh` CLI, or other work that relies on host-side auth or binaries. In this TypeScript handler, the tool was declared without credentials as `{ type: 'custom', name: 'linear_graphql', input_schema: { /* query, vars */ } }`:

```ts
if (event.type === 'agent.custom_tool_use' && event.name === 'linear_graphql' && event.evaluated_permission === 'allow') {
  const result = await linear.request(event.input.query, event.input.vars) // host's key
}
```